**Naming a model line instead of a model ID in Claude Tag**

A full model ID isn't the only way to pick what a Slack channel's sessions use; a model line works too:

```json
{"settings": {"model": "opus"}}
```

Either form is capped at 128 characters and must be usable by the organization with Claude Tag. The choice is the default for sessions already running as well as new ones. A channel's value beats its workspace's, and `null` after inheritance stands for the product's default model. The setting is `model` in the Claude Tag API (beta, Claude Enterprise only).